**Static API key and exported configuration files**

**Static API key** is a **Credential kind** in Claude Desktop on 3P that stores a Claude Platform on AWS key in the configuration. When that configuration is exported, the file holds the key in plain text, and deploying the file places the key on every device. For a deployment to many devices, use AWS sign-in, where people sign in through IAM Identity Center, or a helper script that prints a short-term key.